An architect at a logistics company runs agents in production behind Model Context Protocol (MCP) servers. Her director asks whether the protocol will grow to cover the gaps her team patched by hand, and how such a decision gets shaped.

She can point to the MCP Agents Interest Group. This community group evaluates which of the remaining gaps for agent-backed systems actually require protocol support. It bases its view on production use cases and prototypes. From that evidence it will recommend one of several directions: how to evolve the protocol, creating additional extensions, or documenting how existing MCP primitives (the building blocks that the protocol already has) should be used consistently. The honest answer for her director is that a protocol change is only one possible result. Her team's production experience is the kind of evidence the group works from.